**Q: My understanding is that the Netlify Skills plugin brings in a skill only when the task calls for it. Have I got that right?**

You have. Each skill in the Netlify Skills plugin for Claude Code is loaded on demand, when it is relevant to the work at hand. A skill here is a reference on one part of the Netlify platform, such as edge functions, Image CDN or Netlify DB, and the plugin bundles 12 of them.

The plugin's marketplace listing says this gives Claude precise guidance on modern Netlify patterns, APIs and best practices. For example, a request to add an edge function makes the edge functions reference the relevant one.